To have Claude build rate limiting for a `/api/search` endpoint while you are away, give it behavior that tests can check. State that each API key gets 100 requests per minute, that exceeding the limit returns status 429, that limits reset after 60 seconds, and that different keys are tracked independently. Close by telling Claude to write comprehensive tests first and only then the rate limiting logic that passes them. The result is an effective test-driven development prompt for a Claude Code cloud session, which runs on cloud infrastructure with your GitHub repository.